**Q: We already have a Redis instance that we use as a cache, with eviction turned on. Can I just point the Claude Agent SDK's Redis session store at it?**

That setup risks data loss. With the reference Redis `SessionStore` adapter for the TypeScript SDK, which keeps transcript entries in Redis lists, eviction will silently drop session data. Set `maxmemory-policy noeviction`, or use a dedicated DB.

Plan for growth as well. The adapter's lists are unbounded and have no TTL. If you want sessions to expire, subclass the adapter and apply a TTL with the Redis `EXPIRE` command. The adapter is reference code copied from the SDK repository, so this hardening falls to you before production use.